**The new integration works for some teams only**

Last week an Owner at a construction firm added a connector for the company's scheduling system to Claude Enterprise. The finance team could use it right away, while the site managers can't find it, although nobody edited either team's permissions.

The answer is in each custom role's "All connectors" row on the Connectors tab. A role whose row is set to "Always allow," "Needs approval," or "Blocked" covers a newly added connector at that same level automatically. A role whose row is set to "Custom" treats the new connector as "Blocked" until someone sets it. In this firm, finance has "Needs approval" on that row and the site managers have "Custom." The administrator opens the site managers' role and chooses a level for the scheduling connector. Roles set to "Custom" need this step for each new connector.